Working with an AI system effectively, efficiently, ethically, and safely is a single ability with its own name in Claude Academy's teaching. The "AI Fluency: Framework & Foundations" course calls that ability AI Fluency. A person who gets useful results quickly but ignores ethics or safety meets only part of the definition, since it lists those two qualities next to effectiveness and efficiency.